**The state machine of the Zoom Windows Meeting SDK**

The state machine in the "Authentication Flow Pattern" guide of the Zoom plugin for Claude has six states. An app begins in UNINITIALIZED and reaches INITIALIZED through `InitSDK()`. Calling `CreateAuthService()` plus `SDKAuth()` moves it to AUTHENTICATING. It becomes MEETING READY when the `onAuthenticationReturn` callback delivers `AUTHRET_SUCCESS`. From there, `Join()` or `Start()` leads through JOINING to IN MEETING, which is entered when `onMeetingStatusChanged` reports `MEETING_STATUS_INMEETING`. Controllers can be used in that final state.